When the Claude API summarizes a conversation on the server, the summary comes back in the API response and makes its round trip statelessly, carried by the client into the following request. The feature that works this way is threshold compaction (beta, header `compact-2026-01-12`). Its status for zero data retention, abbreviated ZDR, is eligible, subject to restrictions that apply to Covered Models.